A small vendor in Bangkok and a large restaurant chain in Jakarta differ in size and city, yet Anthropic says both get advice of the same quality, each in the language they prefer. The example appears in Anthropic's case study on Grab, the Southeast Asian super-app. It credits the multilingual capabilities of Claude, with no version specified, as used in Grab's Merchant AI Assistant.